A turn-scoped system message is a `role: "system"` entry in the Messages API `messages` array that reaches the model for a single turn. After that turn it remains in the conversation history and costs no tokens. The feature is in beta, requires the `mid-conversation-system-clear-at-2026-08-21` beta header, and is switched on for a message by setting its `clear_at` field to `"next_user_message"`.